**I want people to be able to configure my plugin. How does `/plugin-dev:create-plugin` handle user settings, and do those files end up in git?**

They are kept out of git. For settings, Phase 5 of this plugin-dev command for Claude Code has Claude add `.claude/*.local.md` to .gitignore. The settings pattern uses a file named for the plugin, and Claude creates an example `.claude/plugin-name.local.md` to serve as documentation. It also puts a settings template in the README and implements the reading of settings in hooks or commands as needed.